Among the clients of a meeting-notes product, a few send transcripts containing protected health information (PHI). An engineer proposes separating them into their own workspace before the company offers Enterprise Frontier Safeguards (EFS).

On Claude Platform, PHI is kept out of EFS with two organizations for customer traffic. The current organization continues to carry the traffic with PHI and doesn't get EFS. A second organization carries the traffic without PHI. It's set to **Customer use** and is separate from the company's internal organization.

If the Verification Portal offers an organization for customer use, the engineer creates or links the second organization there. If it doesn't, he asks the company's Anthropic account team. Once the terms are accepted, both EFS setup and customer onboarding take place in the second organization.